The top-level `<build_output>` element in `prompts/BUILD_PLAN_TEMPLATE.md` of the archived anthropics/riv2025-long-horizon-coding-agent-demo repository asks for three things: the build command (for example "npm run build"), the output directory (for example "dist/") and what that output should contain (index.html, JS bundles, assets). It carries a warning about deploy-preview.yml, the workflow that deploys the frontend to S3 and CloudFront:

```
CI/CD NOTE: deploy-preview.yml looks for dist/ in workspace subdirectories.
If your output directory is different, note it here.
```